List plugins in the Plugins API, filtered by `owner_type=organization`, returns the plugins your organization published, and each one's `id` is the `plugin_` value that a Claude Tag Bundle needs. A Bundle loads plugins into Claude's sessions in Slack. Holding a valid ID doesn't guarantee success, though: the Claude Tag API (beta, Claude Enterprise only) refuses to add any plugin that fails the conditions for adding plugins.